**The computer use tool has an action called `type`, so I assume I override a method named `type` in TypeScript. Correct?**

No. The Anthropic TypeScript SDK spells that method `type_`, with a trailing underscore, on the beta class `BetaAbstractComputerToolset20260801`. It receives a `BetaComputerTypeInput`, and `input.text` holds the text to type. Key presses use a method simply named `key`, which takes a `BetaComputerKeyInput`; fall back to one press when `input.repeat` is missing.

```typescript
protected override async type_(
  ctx: BetaToolsetCallContext,
  input: BetaComputerTypeInput
): Promise<void> {
  await this.display.type(input.text);
}

protected override async key(
  ctx: BetaToolsetCallContext,
  input: BetaComputerKeyInput
): Promise<void> {
  await this.display.press(input.text, input.repeat ?? 1);
}
```

Here `this.display` is your own wrapper around the desktop. Implementing these tools means the constructor needs a `confirm` callback, unless `configs` turns them off.